**Q: With review off and EFS in place, Anthropic retains nothing of ours, right?**

Not quite. Two kinds of data are still stored by Anthropic on Claude Platform.

The first is Batch API batches. Anthropic stores them regardless of whether Anthropic Human Review is on or off, and that includes workspaces using Enterprise Frontier Safeguards (EFS), where your team can't review batch requests.

The second is Claude Managed Agents session data. Anthropic stores each session's data, including its prompts and responses, and EFS doesn't cover it.

Turning off Anthropic Human Review means Anthropic's reviewers no longer review what automated safety monitoring finds. It doesn't end the storage of batches or of session data.